**My notebook opens with "We will build a research agent using the Claude SDK...", lists the SDK methods, and sets the goal "Learn about agents". Would a cookbook audit complain?**

It would flag all three. The cookbook-audit skill in Anthropic's claude-cookbooks repository names three introduction anti-patterns, and your draft matches each. "We will build a research agent using the Claude SDK..." is its own example of leading with machinery. Listing SDK methods or tool capabilities is what it calls a feature dump. "Learn about agents" is one of its two examples of a vague learning objective, the other being "Understand the API". The skill prefers problem-first framing, which opens with the problem being solved, along with specific, actionable learning objectives.